**I set `setting_sources=["user", "project"]` in the Python Claude Agent SDK, and my `CLAUDE.local.md` isn't being read. Shouldn't `"project"` cover it?**

It doesn't, because that file belongs to a third source named `"local"`. In the Claude Agent SDK, `"local"` loads two things. `CLAUDE.local.md` is read from the working directory (`<cwd>`) and its parent directories. `.claude/settings.local.json` is read from `<cwd>/.claude/`, and it can also load from the repository's root when `<cwd>` is inside a git repository. Add the source to your list:

```python
from claude_agent_sdk import ClaudeAgentOptions

options = ClaudeAgentOptions(setting_sources=["user", "project", "local"])
```

Omitting the option gives you the same three sources. The TypeScript name for it is `settingSources`.